**What company information does the written-consent skill in claude-for-legal read before it drafts anything?**

The `/written-consent` skill, part of the corporate-legal plugin in Anthropic's claude-for-legal repository, loads its context from the `## Board & Secretary` heading of the practice profile at this path:

```
~/.claude/plugins/config/claude-for-legal/corporate-legal/CLAUDE.md
```

It takes five things from there. They are the location of the consents repository (where prior consents are kept), the house resolution language, the state of incorporation, the board composition, and the scope of written consents along with any limits on them. The state of incorporation is used for notice requirements, and the board composition supplies the list of signatories.